**Fallback credit platforms and token ownership**

Fallback credit (`fallback-credit-2026-07-01`), which lets a retry redeem a token from a Claude refusal, is in beta everywhere it is offered:

- Claude API
- Claude Platform on AWS
- Amazon Bedrock, including bedrock-runtime
- Claude Models on Google Cloud (Anthropic managed)
- Claude Models on Google Cloud (Google managed)
- Microsoft Foundry

Amazon Bedrock and the Google managed offering have no workspaces. There, the token is bound to the caller identity.